Suppose an application is displaying a story that it streams from the Claude API, and the stream is cut off midway. The text gathered up to that point may be only a fragment of the intended reply. This result is called a partial response, and handling it is one of the recommended practices for streaming with the Anthropic TypeScript SDK: plan for interruptions, because they can leave content unfinished.